Priya, an IT administrator, is asked by a department head to get the company's employee-interview data reachable from Claude. The company has several separate work areas in the interview tool, and she wants to know which ones Claude will see and which connection to pick.

The tool is Ontora, and its Claude connector is set up in three steps. The user signs in with an Ontora account, selects the workspaces to connect, and chooses either the EU or the US connection according to the region where the workspace is hosted. If the department's workspace is hosted in the EU, the EU connection is the right one. As for what becomes visible, access through the Ontora connector follows the user's own workspace membership and permissions, so the department head's access in Claude matches the access that person has in Ontora.